**Questions and Answers: Finding the Right Claude Academy Resource for Your Role**

**I am in IT and am rolling Claude out to my organization. Where do I look?**
Claude Academy has admin guides written for admins and IT staff, covering identity, governance, and enablement. It also lists the tutorial "Claude Enterprise Administrator Guide," which runs 20 minutes.

**What can I send to colleagues who are new to Claude?**
Claude 101 teaches everyday work with Claude. Its coverage runs from the first conversation and effective prompting through projects, artifacts, skills, and connected tools.

**Is there help with picking a model?**
Yes. "Choosing a Claude model for knowledge workers" is a 7-minute tutorial.

**We work in financial services. Is anything aimed at us?**
"Claude for financial services overview" is a tutorial that takes 4 minutes.

**We are a nonprofit. Why are there two guides?**
Their titles name different audiences. The 2-minute "Claude for nonprofits partnership guide for all users" addresses all users, and the 4-minute "Claude for nonprofits partnership success guide for admins" addresses admins.

**Someone on my team wants to make a tool that others can use. What should they study?**
Custom artifacts are the way to build tools in Claude and share them. The tutorial "Build and share tools in Claude with custom artifacts" takes 9 minutes.

**Which of these tutorials is the longest, and which is the shortest?**
The "Claude Enterprise Administrator Guide" is the longest at 20 minutes. The nonprofit guide for all users is the shortest at 2 minutes.